"Can I book Friday afternoon to connect our own Azure key?" asks the engineer behind a solar installer's quote-drafting tool, which calls the Claude API. Her manager wants to know whether anything could block the work that day.

Several things could. Using a key from Azure Key Vault relies on customer-managed encryption keys (CMEK), and four conditions on the Anthropic side must already hold:

- CMEK is turned on for the Anthropic organization.
- The Compliance API is on.
- Anthropic has approved the organization for Access Transparency.
- The person doing the setup has the right role: Organization Admin on Claude Platform, or Owner or Primary Owner on Claude Enterprise.

Because the quote tool is built on Claude Platform, the engineer needs to be an Organization Admin. The Access Transparency approval comes from Anthropic, so she should confirm it before reserving Friday.